**Flashcards: self-hosted Managed Agents workers**

Cover the answer, recall it, then check. All cards concern Claude Managed Agents with self-hosted workers, a beta feature. A worker is the process you deploy to claim work from the queue.

**Front:** Which two choices define a deployment pattern?
**Back:** First, the way work is claimed: always-on polling or webhook-triggered. Second, the place where sessions run: in process or one sandbox per session. The `ant` CLI worker and the SDK workers don't support the same combinations.

**Front:** Under the in-process pattern, who executes tool calls, and where?
**Back:** The worker that claimed the session executes them itself, in one shared working directory.

**Front:** Which pattern does the self-hosted sandboxes quickstart use?
**Back:** One `ant` CLI worker that polls continuously and runs every session in a single process.

**Front:** Do both kinds of worker handle memory stores?
**Back:** Yes. The `ant` CLI worker does so with default sync settings. The Python, TypeScript and Go SDK workers let you configure sync.

**Front:** You are writing your own worker and want working code to consult. Where is it?
**Back:** In the `anthropics` GitHub repositories: `lib/environments` in `anthropic-sdk-go`, `src/lib/environments` in `anthropic-sdk-typescript`, and `src/anthropic/lib/environments` in `anthropic-sdk-python`.

**Front:** How long does a session transcript last?
**Back:** Until you delete it. Sessions are stateful resources.

**Front:** Is Managed Agents eligible for zero data retention (ZDR)?
**Back:** No, with one exception: self-hosted Managed Agents under Legacy ZDR.